Tomasz administers the CDN for a recipe company. Developers ask him to unblock iPhone traffic from their meal planner inside Claude, which loads public food photos and also calls the company's own API.

The planner is an MCP App, an interface that Claude renders for a connector's tool call. To let its iOS requests through, Tomasz configures the infrastructure to allow requests whose `Origin` matches `*.claudemcpcontent.com` and to return a corresponding `Access-Control-Allow-Origin` header.

The wildcard is wider than one app: the MCP Apps of other connectors match it as well and can then read the responses. For that reason he doesn't return `Access-Control-Allow-Credentials`, and he applies the pattern to only two kinds of resource:

- Public files, such as the food photos
- An API that requires a token that the app adds to each request, and that returns `Cache-Control: no-store`